**Class catalogue: building MCP agents for Claude Managed Agents in PHP**

Most typed parameter classes for Claude Managed Agents, a beta API reached through `$client->beta`, are constructed with a static `::with()` method. The calls below assume PHP SDK 1.0.0 or later, since earlier versions require a `type:` argument on most of them.

*From `Anthropic\Beta\Agents`*

- `BetaManagedAgentsURLMCPServerParams` declares an MCP server reached by URL. An entry such as `::with(name: 'github', url: 'https://api.githubcopilot.com/mcp/')` goes in the `mcpServers:` array of `$client->beta->agents->create()`. No credentials are passed here, because auth belongs in a vault, the separate object that stores them.
- `BetaManagedAgentsMCPToolsetParams` goes in the agent's `tools:` array. Writing `::with(mcpServerName: 'github')` points it at the server declared under `name: 'github'`.
- `BetaManagedAgentsAgentToolset20260401Params` represents the agent toolset and accepts `defaultConfig:` and `configs:`.
- `BetaManagedAgentsAgentToolsetDefaultConfigParams` is the value for `defaultConfig:` and carries `permissionPolicy:`.
- `BetaManagedAgentsAutoPolicy` selects the auto permission policy, under which a call can pause for your approval.
- `BetaManagedAgentsWebFetchToolConfigParams` and `BetaManagedAgentsWebSearchToolConfigParams` are per-tool entries for `configs:`.

The four toolset-related entries nest like this:

```php
BetaManagedAgentsAgentToolset20260401Params::with(
    defaultConfig: BetaManagedAgentsAgentToolsetDefaultConfigParams::with(
        permissionPolicy: BetaManagedAgentsAutoPolicy::with(),
    ),
    configs: [
        BetaManagedAgentsWebFetchToolConfigParams::with(enabled: false),
        BetaManagedAgentsWebSearchToolConfigParams::with(enabled: false),
    ],
)
```

With these settings, auto is the toolset's default policy and both web tools are switched off.

*From `Anthropic\Beta\Sessions`*

- `BetaManagedAgentsAgentParams` is the reference to an existing agent, by ID and version, that you hand to a new session. Although its name contains "Agent", its import line uses the Sessions namespace:

```php
use Anthropic\Beta\Agents\BetaManagedAgentsAutoPolicy;
use Anthropic\Beta\Agents\BetaManagedAgentsMCPToolsetParams;
use Anthropic\Beta\Sessions\BetaManagedAgentsAgentParams;
```